Now and then, a podcast platform publishes show notes that break off halfway. Its PHP job streams the notes from Claude, treats the end of the `foreach` loop as success and posts whatever it has collected.

Leaving the loop doesn't prove that the whole message arrived. The Anthropic PHP SDK's `MessageAccumulator`, which assembles the final message from stream events, has a method for this question: `isComplete()` returns false when the stream ended early. The check belongs between the loop and the call to `message()`.

```php
use Anthropic\Lib\Streaming\MessageAccumulator;

$accumulator = MessageAccumulator::forMessages();
foreach ($stream as $event) {
    $accumulator->accumulate($event);
}
if (!$accumulator->isComplete()) {
    throw new RuntimeException('The stream ended early');
}

$message = $accumulator->message();
```

With the exception in place, the job stops before the publishing step when the stream from `$client->messages->createStream(...)` is cut short.